An engineering manager, Dele, has blocked out training time for three new hires and does not want the first morning lost to missing accounts. He needs a readiness checklist for the Claude Academy course "Claude on Google Cloud". The course has four prerequisites:

1. Proficiency in Python programming.
2. Basic knowledge of handling JSON data.
3. A Google Cloud account with Agent Platform access.
4. A Claude API key, held alongside the Google Cloud account.

Dele can check the first two by asking each hire about their experience, and arrange the last two ahead of time. The API key is easy to overlook, but the project in the Model Context Protocol section calls the Claude API directly and requires it.